To get GDP growth and inflation (CPI) for specific quarters into an analysis, a user can have Claude fetch them from the economic data site FRED itself. Claude opens FRED in a new browser tab and takes the indicators directly from the site. In Claude Cowork this is done with the Claude in Chrome connector, and the prompt can simply ask Claude to use Claude in Chrome to open FRED and grab both indicators for the quarters in question.